**The OAuth confirmation checkbox**

The confirmation checkbox appears on the final step of adding a Claude for Government connector when either **OAuth (members sign in)** or **OAuth (pre-registered app)** is chosen. It asks the administrator to confirm that the Model Context Protocol (MCP) server's address is exactly the one intended, because members are sent to a sign-in page that the server chooses. When sign-in happens somewhere other than the server itself, for example when a tenant ID is set for a Microsoft Entra app, the checkbox names both that sign-in address and the server address.